Before a lunchtime talk, a developer at a school-bus routing startup wanted some background reading to hand out. His team was considering Claude on Amazon Bedrock for summarizing drivers' incident logs, and he remembered that AWS had written something about one of the Sonnet models but could not recall where.

The piece is an AWS blog post titled "Introducing Claude Sonnet 4.5 in Amazon Bedrock". It is an additional resource for using Claude on Bedrock's `bedrock-runtime` endpoint, home of the `InvokeModel` and `Converse` APIs, and its address is https://aws.amazon.com/blogs/aws/introducing-claude-sonnet-4-5-in-amazon-bedrock-anthropics-most-intelligent-model-best-for-coding-and-complex-agents/.

He can paste that link into the invitation. Colleagues who ask about cost can be sent to the Amazon Bedrock pricing page at https://aws.amazon.com/bedrock/pricing/ or to "Cloud platform pricing" in Anthropic's documentation.